A developer on a recycling-pickup reminder service wants her existing Claude workspace managed under the beta resource type. She edits the type in the block header, tells Terraform the old and new addresses are the same object, and runs a plan. It stops with this error:

```
Unable to Move Resource State
```

The cause is the `moved` block she added. In the Anthropic Terraform provider, `moved` changes a resource's address without archiving it, but it can't change the resource's type. Going from `anthropic_workspace` to `anthropic_beta_workspace` is a type change.

That conversion has its own steps, which are on the `anthropic_beta_workspace` reference page in the Terraform Registry, at https://registry.terraform.io/providers/anthropics/anthropic/latest/docs/resources/beta_workspace. She should follow those and keep `moved` blocks for changes in which only the address differs.